Explaining a metric's movement means describing the change and its significance, offering a probable reason, and judging whether it was a one-off or will persist as a sustained trend. The probable reason draws on segment analysis, on metrics that correlate with it and on events already known. This treatment, applied only to metrics worth discussing, makes up the Trend Analysis part of the review in metrics-review, a skill from Anthropic's Product Management plugin.